Who renews the proxy's certificate when you issued it from your own certificate system? On a Claude Enterprise MCP tunnel, you do, and it has to happen before the certificate expires. The deployment in that configuration runs without a renewal job, and it has no setup component either. This is part of the trade-off of the option that keeps the certificate authority (CA) key out of the deployment, "Your own server certificate".